Priya, a first-year analyst, has notes on several acquisitions in her sector and needs a layout that lets her senior colleague compare them at a glance. The valuation-methodologies reference of the initiating-coverage skill, part of the equity-research plugin in Anthropic's anthropics/financial-services repository, lays out a precedent transactions table for this job. Precedent transactions are past M&A deals for similar companies.

Each deal takes one row, with columns for date, target, acquirer, deal value, EV/Revenue, EV/EBITDA, premium and rationale. EV stands for enterprise value. One illustrative row reads Q1'24, CompX, BuyerA, $5.0B, 4.0x, 14.0x, 35%, "Market consolidation". A final median row summarizes the multiples and the premium, shown in the example as 3.8x EV/Revenue, 13.0x EV/EBITDA and 31%. The rationale column records why each buyer did the deal.